RFC 7009 is the token revocation standard, and Claude Platform OAuth (beta) applies it at `https://auth.claude.com/v1/oauth/revoke`. Besides a token, the endpoint takes a connection ID, which identifies a recorded link to your app and starts with `ocon_`, or a user profile ID, which identifies the record in your Claude organization that stands for a customer. The parameters are `token`, `connection_id`, and `user_profile_id`. Sending none of them, or more than one, returns `invalid_request`.